An operator who discovers a new rule halfway through a session can make it take effect from that moment forward. In the Claude Messages API, the rule goes into `messages` as its own entry with `"role": "system"`, and it governs the conversation from where it sits. The body may be a string or content blocks, just as in other turns. This is a mid-conversation system message, a stable feature that needs a supported model such as Claude Opus 5.6; on unsupported models, the top-level `system` field is the alternative.

```json
{
  "role": "system",
  "content": [{ "type": "text", "text": "The session deadline is now 17:00." }]
}
```